**My Rust code awaits a `list()` call and some items are missing. I expected it to return everything. Is this a bug?**

That is the normal behavior. In the Claude API Rust SDK (the `anthropic` crate, in beta), awaiting a `list()` call returns a single page of results, so items on later pages aren't in what you got back.

To have the SDK fetch every page for you, make two changes. Call `.auto_pager()` on the `list()` call in the place where you had `.await`. Then loop on `try_next().await?` against the pager it returns, and the SDK requests the further pages without any paging code from you.